A colon is required near the end of the route and forbidden in the mapped model IDs when self-hosted Claude Managed Agents calls a gateway in the `rawPredict` style of Claude Models on Google Cloud (Google managed). The route in `inference.gateway.url` ends in `/{model}:rawPredict`, while a `model_map` value such as `"claude-sonnet-5"` stays colon-free. Authentication uses the gateway's own credential from the `credentials` block, left as it is, and the server obtains no Google credential. These rules come with `inference.gateway.format` set to `vertex-raw-predict` under the `gateway` provider.